Before shipping a smartwatch view for her gardening-advice chat, a developer searches for the beta flag she assumes is needed to shorten Claude's replies partway through a conversation. No flag is required. Mid-conversation system messages, which are `role: "system"` entries placed inside `messages`, need no beta header in the Claude API. The TypeScript SDK sends them through the regular `client.messages.create`.

```typescript
const response = await client.messages.create({
  model: MODEL_ID, // must support mid-conversation system messages
  max_tokens: 16000,
  system: [
    { type: "text", text: STABLE_SYSTEM, cache_control: { type: "ephemeral" } },
  ],
  messages: [
    ...history,
    { role: "user", content: userMessage },
    { role: "system", content: "Terse mode enabled - keep responses under 40 words." },
  ],
});
```

The unchanging instructions stay in the top-level `system` block, marked for caching with `cache_control: { type: "ephemeral" }`, while the new instruction follows the user's message. `MODEL_ID` must name a supporting model, because others return a 400.